Marcus, the Primary Owner of a publishing company's Claude Enterprise organization, hears from editors who would like to log in with just their email address. He assumes he must tear out the link to the company's login provider, and he dreads rebuilding it later.

No removal is needed. Switching off "Require SSO for Claude" (or "Require SSO for Console" for a Claude Console organization) only makes single sign-on (SSO) optional. The connection to the Identity Provider stays in place, and users can pick either "Continue with SSO" or "Continue with email" at login.

Fully disconnecting SSO is a different action. It means deleting the connection through "Manage SSO" and "Delete connection", and that deletion can't be undone. For Marcus, the toggle under Authentication on the Organization and access page is enough.